The procedure-coding skill in Anthropic's anthropics/healthcare GitHub repository excludes two code patterns from its final answer. In Step 3, where Claude lists the codes that belong on the claim, the skill says: "Do not output J#### or Q#### codes." The notation stands for the letter J or the letter Q followed by four digits, the letter-plus-four-digits shape used by HCPCS Level II codes.